To plan a training session, a developer at a furniture-design firm counts how many colleagues have saved instructions for Claude, using the Compliance API's user preferences endpoint. In January the count dropped, and several enthusiastic users showed up with nothing saved.

The drop may not mean that anyone deleted anything. On January 5, 2027, the user preferences endpoint, which is in beta, began withholding some members' saved instructions. The change affects some of the members who were part of a domain claim, or who started moving their personal account's data into an organization. It does not cover every member in those groups.

Affected members appear to have no instructions, and they keep appearing that way even if they save new ones later. Asking colleagues to save again won't restore the count, and the developer should not read an empty result as proof that no instructions exist.